Every term, a school district's office turns attendance spreadsheets, scanned forms and PDF tables into a slide deck and a printed report. A developer is about to stand up a conversion server so that Claude receives only plain text.

Claude can handle those files itself with the code execution tool, whose container comes with file-processing libraries already installed:

* **Spreadsheets and tabular data:** openpyxl, xlsxwriter, xlrd, pyarrow
* **Office documents:** python-docx, python-pptx
* **PDFs:** pypdf, pdfplumber, pypdfium2, pdf2image, pdfkit, tabula-py, reportlab[pycairo], Img2pdf
* **Images:** pillow

Add `{"type": "code_execution_20250825", "name": "code_execution"}` to the request's tools, and ask Claude to copy the deck and report into `$OUTPUT_DIR`. Files at the top level of that directory come back as `file_id` entries to retrieve with the Files API. The container is offline, so Claude can't install further packages.